**Could a transcript land in an EFS bucket under the wrong key, or overwrite another one?**

*I'm reviewing the S3 setup for Enterprise Frontier Safeguards. What makes sure transcripts use the stack's KMS key, and what stops an existing object from being replaced?*

Conditions on `s3:PutObject` handle both. In the CloudFormation template for an Enterprise Frontier Safeguards (EFS) customer-held bucket, a write through the transcripts role has to request SSE-KMS (server-side encryption with a KMS key) and give the full ARN of the stack's key, `RetentionKey`. Every transcript is then encrypted under that key. The request also needs an `If-None-Match` header, which makes S3 reject a write to a name already in use.

The condition on writes under `transcripts/` reads:

```yaml
Condition:
  StringEquals:
    aws:SourceIdentity: anthropic-efs-transcripts
    s3:x-amz-server-side-encryption: aws:kms
    s3:x-amz-server-side-encryption-aws-kms-key-id: {"Fn::GetAtt": [RetentionKey, Arn]}
  "Null":
    s3:if-none-match: "false"
```